An alert reaches Ingrid, who administers her company's Claude API integration: the startup check that fetches available models failed with status 400. The log line holds only that number, so she cannot tell one failure from another.

The List Models endpoint (beta, `GET /v1/models`) has two specific error codes that share HTTP status 400: `claude_code_key_creator_not_member` and `organization_on_hold`. The status cannot separate them. The code sits in the response body, as the value of `error.details.error_code`, and that is the field her logging should record.

```bash
curl https://api.anthropic.com/v1/models \
    -H 'anthropic-version: 2026-10-21' \
    -H "Authorization: Bearer $ANTHROPIC_API_KEY" \
  | jq -r '.error.details.error_code'
```

These two are not the only possible failures. Any Claude API method, List Models included, can also return the general HTTP errors, so her handler needs a branch for responses that match neither code.